The handover step of `/claude-api build-eval`, the claude-api skill's workflow for building an eval of a Claude-powered application, closes with a short summary. That summary says where each artifact lives and what the baseline score was. An eval in this workflow consists of a set of input examples, a way to run the app against each input and a way to grade each output. The baseline score comes from a full run against the model the user cares about, and the report for that run is `.claude/hillclimb/<flow>/report.html`.